**`claude_meetings`**

`claude_meetings` is a `product` value described for the legacy Claude Enterprise endpoint `GET /v1/organizations/analytics/user_cost_report`. It covers work that Claude Meetings runs for the organization rather than for a user account. Some of that work is reported under `claude_code` instead, including work from before the organization's reports began to show `claude_meetings`. Other Claude Meetings usage, such as Claude using a member's connectors in a meeting, is reported as the member's own usage and not under this value.